**What `session.error` means at web tool initialization**

Among the events of a Claude Managed Agents session (beta, header `managed-agents-2026-04-01`), `session.error` can report a web tool configuration problem discovered late. The API validates `web_search` and `web_fetch` settings when an agent or a session's `tools` are created or updated. The session then checks them once more when it first initializes the tool. A setting that passed earlier but fails this second check triggers `session.error`. The session makes no retry and goes back to the `idle` state.